**Briefing: The PopHIVE Public Health Data Plugin for Claude**

*Provenance.* PopHIVE Public Health Data is a plugin in the Claude marketplace. Its listing states that it offers comprehensive access to the public health datasets of PopHIVE, which come from Yale School of Public Health.

*Surveillance and prevalence data.* Among the data that the plugin includes are four kinds worth noting together:

- respiratory disease surveillance, taken from multiple CDC systems
- wastewater monitoring
- Google Health Trends
- chronic disease prevalence data

The respiratory surveillance is described as coming from more than one CDC system, although the listing does not name those systems individually.

*What the listed version added.* The version described in the marketplace listing brought in three new datasets. One covers hospital capacity, a second covers injury and overdose deaths, and a third covers youth mental health emergency department visits.

*Tools.* The plugin exposes five tools, which the listing gives by name:

```
filter_data
compare_states
time_series_analysis
get_available_datasets
search_health_data
```

These identifiers are written in lowercase with underscores between words. The listing presents them as a plain list of names and does not document their parameters.

*Summary for planning.* A team weighing this plugin is looking at Yale School of Public Health datasets, extended in the listed version by three additions, and reached through five named tools.